# The Update Workspace endpoint in the Claude API

An existing Workspace is changed through Update Workspace, an endpoint in the Claude API's beta organization API:

```http
POST /v1/organizations/workspaces/{workspace_id}
```

The path parameter `workspace_id` is a string that identifies the Workspace to change. Two headers, `anthropic-version` and `anthropic-beta`, are accepted, and both are optional.

## What the body can carry

None of the seven body parameters is required, so a request can carry only the settings it means to change:

| Parameter | What it covers |
|---|---|
| `name` | The Workspace's name |
| `display_color` | Its color in the Anthropic Console |
| `tags` | User-defined key-value labels |
| `data_residency` | Permitted and default inference geos |
| `external_key_id` | A customer-managed encryption key configuration |
| `inference_data_privacy` | Retained data, transcript copies and human review |
| `user_profile_id` | A user profile that inference requests must name |

## The descriptive fields

The first three rows describe the Workspace, and each one has a format rule.

A `name` must be at least 1 character and at most 255 characters long, which rules out an empty string.

The `display_color` value is the hex color code that represents the Workspace in the Anthropic Console. It has to match the pattern `^#[0-9A-Fa-f]{6}$`: a leading `#` followed by exactly six hex digits, seven characters in all. Uppercase and lowercase digits both fit the pattern, while a three-digit shorthand such as `#fff` does not.

The `tags` parameter is a map of string keys to string values, and it also accepts null. Keys are chosen by the organization, with one restriction: a key may not begin with `anthropic`.